A request to build a user-management REST API can state far more than a tech stack and a list of endpoints. It can also define the data model, security rules, validation, error handling and response formats, then go on to testing, additional features, project structure, deliverables, performance considerations and development standards. Anthropic shows a Claude Code prompt covering all of these topics in its guide "Scaling agentic coding across your organization", where it appears in Chapter 08, the appendix, under the label "well-structured prompt example".